# Get Connector Usage in the Claude API

Get Connector Usage is a beta endpoint of Anthropic's Claude API. It reports how an organization's connectors were used on a given day. A client calls it with the HTTP GET method at this path:

```
GET /v1/organizations/analytics/connectors
```

The path moves from the general to the specific. After the `/v1` prefix comes `organizations`, then `analytics`, and finally `connectors`, the subject of the report. The Claude API reference follows the same order and files the endpoint on its Connectors page, under the beta organization analytics heading.

Three properties describe what the endpoint returns. The first is the breakdown: usage is reported per connector, so the results are organized by individual connector. The second is the time frame, which is one given day. The third is delivery, which uses cursor-based pagination.

Pagination means that a result set can be split into pages that are fetched one after another. In the cursor-based form, a marker called a cursor records a position in the results, and the client uses that marker to continue from where the previous page ended. For Get Connector Usage, this means that one day's per-connector usage can be read a page at a time.